One shared build machine serves two products at a comic-book publisher. The older job calls Claude with Anthropic credentials. The newer one, which drafts issue blurbs, is meant to go through the company's Google project, but it seems to be running under the older job's identity.

The `ant` CLI can use Anthropic credentials instead of its Google Cloud settings. Before running it against Claude Models on Google Cloud (Anthropic managed), make sure none of these is set: an API key, an authentication token, a configuration profile named by `--profile` or `ANTHROPIC_PROFILE`, or any of Anthropic's federation variables.

The blurb job can clear the profile variable and all five federation variables in its own shell:

```bash
unset ANTHROPIC_PROFILE
unset ANTHROPIC_FEDERATION_RULE_ID ANTHROPIC_ORGANIZATION_ID \
  ANTHROPIC_SERVICE_ACCOUNT_ID ANTHROPIC_IDENTITY_TOKEN \
  ANTHROPIC_IDENTITY_TOKEN_FILE
```

It must also drop the API key, the authentication token, and any `--profile` flag.